**"You've hit your Opus limit" and "You've hit your Sonnet limit" in Claude Code**

"You've hit your Opus limit" and "You've hit your Sonnet limit" are model-specific usage messages in Claude Code. After either one, the developer can run `/model`, the command for switching models, pick a model outside the named family, and keep working. The same step doesn't help after a session or weekly limit message on a subscription plan, because those usage windows are shared across all models.